Entries under **Test users** for a Sign in with Claude app (beta) are Claude account email addresses, and the list has room for 10 people at most. Each entry is compared exactly with the account's address, with letter case as the only thing ignored. A plus suffix therefore matters: `name+test@example.com` and `name@example.com` count as two separate addresses. You edit the list on the app's **Settings** tab in the Claude Console and confirm with **Save changes**.